# SCIM or JIT? Choosing how Okta users are provisioned in Claude

Okta single sign-on (SSO) for Claude works with Team plans, Enterprise plans, and Console organizations that have a parent organization. Provisioning is how a person gets created in the Claude organization, and two methods exist: SCIM and just-in-time (JIT).

**Which plan are you on?**

- *Team plan:* SCIM is not available. Skip the SCIM configuration in Okta; JIT provisioning can be used instead.
- *Enterprise plan:* SCIM provisioning is available.
- *Console organization:* SCIM is offered to eligible organizations only.

**When should people appear in Claude?**

Under either method, access begins in the **Assignments** tab of the Claude app in Okta, where you assign the people or Okta groups that should use Claude. The methods differ in what follows. With SCIM enabled, Okta provisions assigned people automatically. With JIT, an assigned person is provisioned the first time they log in through SSO. An Enterprise admin who wants provisioning to follow from assignment alone would choose SCIM.

**Will Okta groups decide roles or seat types?**

Group mappings connect Okta groups to Claude roles or seat types, and they are active when **Enable group mappings** is turned on for JIT or SCIM. Pairing them with JIT carries a specific risk: a user whose sign-in includes no mapped group is removed from the organization at their next login. That situation arises when the Okta SAML app lacks a Group Attribute Statement named "groups", because sign-ins then arrive with no group information. If you choose group mappings, add that statement and give it a filter that includes every Okta group you map.